A yoga studio owner has two messages to send. One regular asked last month about a class that is now back on the schedule, and separately she wants to announce a spring offer to everyone who has chatted with the studio. She is nervous about messaging the wrong people by accident.

The MyChatBot connector for Claude covers both cases. It can send one customer a message on that customer's channel, or launch an outreach campaign to a whole audience. According to MyChatBot's listing, Claude previews exactly who it will reach and waits for the user's approval before anything sends. She reviews the preview, and the send goes ahead only after she approves it.